`cold-start-interview`, a skill in the ip-legal plugin from Anthropic's claude-for-legal repository, tells Claude to read the practice documents a lawyer shares during setup and extract the actual positions in them. It names four: enforcement thresholds, the approval chain, brand watch settings and open source (OSS) rules. Claude is also told to note the deltas, meaning the differences between the positions the lawyer states and what the templates and playbooks actually require.